**Is an idle Managed Agents session really finished?**

Going idle does not always mean a Claude Managed Agents turn is over: a stop reason of `requires_action` keeps the Python reference loop for custom tools (beta; Python 3.11+, `anthropic` 2.19.0+) working. Any other stop reason marks the turn complete and discards pending calls, which are likewise discarded on `session.status_terminated` or `session.deleted`. Later activity in the form of `session.status_running`, `user.message` or `user.define_outcome` cancels the completed mark. The check itself happens on the `session.status_idle` event.

```python
if event.type == "session.status_idle":
    done = event.stop_reason.type != "requires_action"
```